**`/config key=value` in Claude Code**

`/config key=value` is a command form that Claude Code 2.1.181 (June 17, 2026) added for setting any setting straight from the prompt. It was released to work in interactive sessions, in print mode (`-p`) and in Remote Control. For example:

```
/config thinking=false
```

Two days later, Claude Code 2.1.183 (June 19, 2026) added a companion, `/config --help`, which lists every shorthand key available for the `key=value` form.